Resources are the third level of progressive disclosure in Agent Skills, the staged loading in which agents take in more detail only as a task calls for it. The level covers the files bundled with a skill, for example those in `scripts/`, `references/` or `assets/`. Agents load these files as needed, only when required. The two earlier levels are metadata, loaded at startup, and instructions, loaded on activation.